Developers looking for a "paused" status on a dynamic workflow run in Claude Managed Agents (beta) should know that the platform calls this state `idle`. A run enters it when, for example, the session hits its budget. The notification identifies the run through `workflow_run_id` and says nothing about why it stopped progressing, and it may be absent when an interrupt caused the pause. Its event type is `workflow_run.status_idle`.